# Design note: whose identity Claude Tag uses

Claude Tag, which is Claude in Slack, doesn't use one identity everywhere. The place where a request is made decides which account it runs on.

**Channels.** Here Claude acts under its own service accounts. Its starting reach is small: reading and posting in the channels it has been added to, and keyword search across public channels. External systems stay out of reach until an Owner or a Claude Tag admin adds Claude Tag connectors. Each connector has its own coverage, chosen by an admin, which can be as wide as every channel or as tight as one.

The trigger makes no difference to the handling. A scheduled run and a typed message are both channel requests, both run in an isolated sandbox, and in neither case are the credentials you provision placed in that sandbox.

**One-to-one DMs.** When a member who has connected a Claude account sends Claude a one-to-one direct message, the request runs on that member's own claude.ai account rather than under the channel service accounts. Both conditions matter: the DM is one-to-one, and the member has connected a Claude account. DMs from members without a connected account are a separate case that this rule doesn't cover.

| Where the request is made | Account it runs on |
| :- | :- |
| Channel, typed by a person | Claude's service accounts |
| Channel, triggered by a schedule | Claude's service accounts |
| One-to-one DM from a member with a connected Claude account | The member's claude.ai account |